A conference app had an agent compile session feedback every evening during a three-day event. The event is over, and the developer is cleaning up. One recurring job is finished for good, and another might be reused next month with a different schedule.

Both are scheduled deployments in Claude Managed Agents (beta), which start agent sessions on a cron schedule, and they call for different treatment. The finished job can be archived with the Python SDK:

```python
client.beta.deployments.archive(deployment.id)
```

Archiving is terminal. The schedule ends, and the deployment cannot be modified afterward. The job that might come back should be paused with `client.beta.deployments.pause(deployment.id)`, because a pause only suppresses scheduled triggers and can be reversed with `client.beta.deployments.unpause(deployment.id)`. Archiving that second job would leave the developer unable to edit its schedule next month.